**Four smaller questions, six calls**

A backend developer is estimating how many Claude API calls a filing-comparison feature will make. His spreadsheet assumes one call for each smaller question that the system asks itself, and it comes up two short against a logged run.

The Claude Cookbook notebook "SubQuestionQueryEngine" (March 1, 2024) shows where the other two fall. It uses LlamaIndex's Python `SubQuestionQueryEngine`, which decomposes a multi-document query into sub-questions, with `claude-opus-5-5` as the LLM:

```python
response = await sub_question_query_engine.aquery("Compare the investments made by Uber and Lyft")
```

That query generated four sub-questions and logged six `POST https://api.anthropic.com/v1/messages` requests:

- One request came before the line "Generated 4 sub questions."
- Four requests accompanied the four sub-answers.
- One more followed the last sub-answer, before the final response was displayed.

For this run, his count should be six rather than four.